**Worked example: a due diligence data room with the DocSend connector for Claude**

An adviser on an M&A (mergers and acquisitions) deal wants to run due diligence through the Dropbox DocSend connector for Claude. For this workflow, the connector's marketplace listing says it supports creating and managing data rooms, adding content, granting or updating access, creating secure links, reviewing buyer activity, and identifying the most engaged parties. The listing gives tool names without descriptions, so the pairings below go by name.

1. **Build the structure.** The adviser asks Claude to set up a DocSend Space with folders and groups. The matching names are `create_space`, `create_space_folder` and `create_space_group`.
2. **Add and arrange content.** Six tools handle content: `upload_file_to_space`, `request_space_upload`, `move_space_content`, `rename_space_content`, `read_document` and `list_space_content`.
3. **Create links.** The adviser asks for a link to share with buyers, which points to `create_space_link`.
4. **Make changes later.** As the deal develops, `update_space`, `update_space_group` and `update_space_link` are the tools named for revising a Space, a group or a link.
5. **Review activity.** The adviser asks which buyers have been active and which parties are the most engaged.

One condition applies to every step. The connector lets Claude work with the DocSend Spaces, content, links, permissions and engagement data that the adviser has authorized, and it respects the access controls that the adviser already has in place.